**Q: My instrument writes dates in its own style, and I was planning to normalize them to ISO 8601 for the Allotrope output. Is that the format the skill expects?**

It is. The field classification guide in the instrument-data-to-allotrope skill (Bio-Research plugin, anthropics/knowledge-work-plugins repository) specifies ISO 8601 for timestamps in the Allotrope Simple Model (ASM). Its example looks like this:

```
2024-01-15T10:30:00Z
```

The rule is given for the guide's timing category as a whole. That category includes `measurement-time` in `measurement-document`, the run boundaries `analysis-sequence-start-time` and `analysis-sequence-end-time` in `analysis-sequence-document`, and the data export time kept as a custom field in `data-system-document`.